A customer-support bot starts conversations on Claude Opus 5.5, and a router sometimes hands them to a different model midway. The harness never edits earlier turns, yet some conversations still lose their earlier reasoning.

Preserved thinking on the Claude API runs two checks. Each `thinking` block's `signature` records both the conversation and the model that produced it. One check requires the conversation to match what was sent. A separate model check decides whether the current model can read the block at all. When a conversation is routed to a model that cannot read its earlier thinking, the result is `model_binding_mismatch`.

A preserved-thinking migration report tracks these cases under their own heading, reasoning lost by routing, apart from the history edits. The developer lists the conversations involved, the turns affected, and the routing decision recommended.